# How to handle a Claude Code marketplace on a network drive

A marketplace is a catalog of plugins for Claude Code. If your `team-tools` marketplace sits on a network drive, `claude plugin list` may report `Marketplace team-tools is added but ignored`, and its plugins stop loading. The check covers both the marketplace's directory and the folder or file it was added from. It also fails for a path with a `.` or `..` segment, or one that couldn't be checked.

## Option A: keep it on the network

1. Declare the marketplace under the `extraKnownMarketplaces` setting in your user settings or in managed settings.
2. Don't rely on the repository for this. A declaration in a repository's `.claude/settings.json` or `.claude/settings.local.json` doesn't count.
3. Keep the declaration and the registered source the same. If they differ, the marketplace is ignored with `Its source doesn't match its extraKnownMarketplaces entry in user or managed settings`. Resolve that by re-adding from the declared source or by editing the declaration. `claude plugin marketplace add` rejects the same mismatch with a `Cannot add marketplace` error.

## Option B: move to a local copy

A marketplace added from a folder or file, and not trusted through Option A, must be re-added from a copy on this computer.

1. Copy the marketplace to your computer.
2. Remove the ignored entry in your shell:

   ```shell
   claude plugin marketplace remove team-tools
   ```

3. Add it again from the local path with `claude plugin marketplace add`. A supported source of another kind works as well.
4. Reinstall its plugins, because the remove command uninstalled them:

   ```shell
   claude plugin install <plugin>@team-tools
   ```